A procurement lead at a mid-sized logistics firm has three software renewals coming up. Before she talks to any sales team, she wants a rough sense of what each product might cost, who the vendor is, and what else it sells. She would like to ask about all of this from inside Claude.

The Claude marketplace on claude.com lists a plugin for this kind of need, called Vendr Software Pricing Tools. It provides Model Context Protocol (MCP) tools for Vendr software pricing insights. According to its listing, users can get three kinds of information through it: price estimates, company information and product catalog data. Those cover her questions about cost, vendor and product range.

To get it, she opens the Vendr Software Pricing Tools page in the Claude marketplace and selects "Add to Claude", which opens in a new tab.